**When Claude answers from our knowledge base, I'd love to see which article it drew on. Can I get that while also keeping replies in a fixed shape?**

You can pair retrieval grounding, where Claude answers from entries supplied in the prompt, with a required response format that includes a field for the entry:

```text
<response>
  <kb_entry>Knowledge base entry used</kb_entry>
  <answer>Your response</answer>
</response>
```

In Anthropic's IT support example, the sample reply to a forgotten-password question fills the field with the entry's ID and title, "1: Reset Active Directory password", and puts the reset steps in `<answer>`. A question about working from home gets "2: Connect to VPN". Those values come from the `<id>` and `<title>` tags on each knowledge base entry in the prompt.